**Q: I'm new to supporting Claude Desktop on 3P. A user's local Microsoft 365 connector won't sign in. Which log should I ask for, and where is it?**

Ask for `mcp-server-office365-builtin.log`. The connector writes its sign-in errors and Microsoft Graph errors to that file, which sits in the Claude Desktop logs directory:

- macOS: `~/Library/Logs/Claude-3p/`
- Windows: `%LOCALAPPDATA%\Claude-3p\logs\`
- Linux: `~/.config/Claude-3p/logs/`

The same directory holds `main.log`, which is where configuration parsing and connection lifecycle messages appear. Read that one when you suspect the connector's managed configuration entry or its connection, and read the connector's own file for sign-in failures.